**`agent_type` on `claude_code.subagent_completed`**

`agent_type` reports the subagent type on Claude Code's `claude_code.subagent_completed` OpenTelemetry event. Built-in agent names appear verbatim, and so do the names of agents from official-marketplace plugins. Any other agent name is replaced with `"custom"` unless the environment variable `OTEL_LOG_TOOL_DETAILS=1` is set:

```bash
export OTEL_LOG_TOOL_DETAILS=1
```

With that variable set, the replacement does not happen.